The platform lead at a game studio published a short list of approved MCP servers, then found an artist's machine running one she had never approved. The artist had simply added it to an allowlist in his own settings.

Claude Code behaves this way by default: `allowedMcpServers` entries from every settings scope combine into one allowlist, so users can broaden it. To make only the managed list count, she sets `allowManagedMcpServersOnly` to `true` in managed settings:

```json
{
  "allowManagedMcpServersOnly": true,
  "allowedMcpServers": [
    { "serverUrl": "https://api.githubcopilot.com/*" },
    { "serverUrl": "https://*.internal.example.com/*" }
  ]
}
```

With that flag, allowlists outside managed settings no longer count when Claude Code merges the lists, and the artist's addition is ignored. Users keep the ability to block servers through `deniedMcpServers` entries in their user settings.